**Q: Was the code from Rakuten's seven-hour vLLM test any good? And did it matter to management?**

It measured well, and it influenced the company's direction. In that test, Claude Code spent seven hours implementing an activation vector extraction method in vLLM, a large open-source library. Anthropic's Rakuten case study reports that the implementation achieved 99.9% numerical accuracy compared to the reference method.

The case study gives two reasons that together convinced Rakuten's leadership that Claude Code could transform its development process. One was this technical result. The other was Anthropic's commitment to responsible AI, which aligned with Rakuten's own values.